**Worked Example: What the Smallest Claude Enterprise Plan Costs**

Suppose a company wants Anthropic's Claude Enterprise plan at its minimum size. The plan lists at US$20 plus tax per seat per month, billed annually, and it requires an annual commitment and at least 20 seats.

- One month of seats: 20 seats × US$20 = US$400
- One year of seats: US$400 × 12 = US$4,800 before tax

That US$4,800 is the seat charge only. Usage is charged separately at API rates, based on what the team uses, so the total depends on activity. Usage limits apply, and Anthropic may change prices and plans at its discretion.

**What the plan covers.** It includes Enterprise security and compliance, chat, Claude Code, Cowork, connectors, SSO (single sign-on), directory sync (SCIM) and audit logs, among other features. Employees get secure access to these products and to their company's connectors, while IT and security staff get admin controls, management and visibility.

**How Claude Platform billing differs.** A company that builds its own products on the Claude API through Claude Platform can deploy self-serve through the Claude Console with pay-as-you-go pricing. That option comes with usage-based tiers, rate limits that increase automatically, access to all Claude models, and prompting guides and developer docs. A Platform customer that wants billing via monthly invoices contacts Anthropic's sales team, which also arranges custom rate limits, Anthropic-supported onboarding, prompting support and deployment support.